`user_cost_report` and `user_usage_report` can be incomplete for the latest hours in the Claude Enterprise Analytics API. Some of that recent usage and cost has no product and no user yet, so these two reports leave it out, and a cost or usage report grouped by `product` lists it under `product: null`. A later data refresh assigns the product, plus the user if there is one. When requesting recent days again, replace the stored rows instead of merging them, so that the same cost is not counted twice.